**Q: If I put my company's root domain on the web fetch allowlist for my Bedrock agent, its subdomains are covered too, correct?**

Correct. In the Anthropic Terraform provider's `anthropic_beta_bedrock_agent` resource, a Managed Agents agent on Amazon Bedrock, the `web_fetch` config takes `allowed_domains`, a List of String. With it set, the tool fetches only URLs whose host is one of the listed domains or a subdomain of one. Listing `example.com` therefore also permits `docs.example.com`. One restriction applies: `allowed_domains` cannot be combined with `blocked_domains`, so you can't use the blocklist to carve exceptions out of the allowlist.

```terraform
tools = [{
  agent_toolset_20260401 = {
    configs = [{ web_fetch = { allowed_domains = ["example.com"] } }]
  }
}]
```